**Picking out admins, developers or billing members**

In a Console or API organization, the member list can be narrowed to admins, developers, billing members, or those with the `user` or `claude_code_user` role. The exact strings are `admin`, `developer`, `billing`, `user` and `claude_code_user`, and this set applies to those organization types, not to Claude Enterprise. They are passed through the `roles[]` query parameter of List Users (`GET /v1/organizations/users`), a beta Claude API endpoint.

```bash
curl -g "https://api.anthropic.com/v1/organizations/users?roles[]=billing" \
    -H "Authorization: Bearer $ANTHROPIC_API_KEY"
```